A meeting-notes tool sends Claude a lengthy prompt and receives a lengthy reply, and both sides add to the wait. Trimming the input leaves less to process, while trimming the expected output leaves less to generate. Cuts should go only as far as performance stays high, and the team might have to experiment with how clarity, quality and token count trade off. This latency technique for the Claude API is optimizing prompt and output length.